In June 2024, a sports-statistics company ran its match-recap generator in two places: one team called the Claude API directly, and another worked through Amazon Bedrock. A third group was evaluating Vertex AI. The product lead wanted all three on one model so that recaps would come from the same place, and asked whether the newly announced model would reach each of them.

It did. On June 20, 2024, Claude Sonnet 3.5 became available across the Claude API, Amazon Bedrock, and Vertex AI. Anthropic described it at the time as its most intelligent model yet. All three groups could therefore choose Claude Sonnet 3.5 on the platform that they were already using. An upgraded Claude Sonnet 3.5 followed on October 22, 2024, announced as available on the Claude API.